**Q: Someone quoted me a figure that 97% of Insight Health's critical alerts close with no engineer involved. Is that a real number?**

It is the figure in Anthropic's September 2026 article on healthcare organizations: since Claude Tag, which brings Claude into Slack as a teammate, went live, 97% of alerts in Insight Health's critical alert channel had closed without an engineer having to step in. Insight Health paired Claude Tag with its own agent, Zeus, for alert work. Co-founder and CTO Saran Siva said, "Everyone in the Slack channel sees both agents' reasoning and how they divide the work," adding, "That transparency builds trust and teaches the team how to get the most value out of the agents."